**Q: I'm new to all this. If I tell Claude about an application I want and it uses the Pega Blueprint connector, what do I actually get back? Do I have to ask for each piece separately?**

You don't need to request the parts one at a time. With the Pega Blueprint connector, you describe what you want and Claude calls the Blueprint tool, which produces a full application design in one step. The Claude marketplace listing names five things that the design covers: the case lifecycle stages, the steps within each of those stages, the supporting data objects, the channels, and the personas. All five come from that one generation step.